**`include_archived`: locating a store that destroy skipped**

`include_archived` is used when listing memory stores to find the ID of one that has been archived. You need it because the Anthropic Terraform provider stops managing a memory store once someone archives it. `terraform destroy` still succeeds, yet the store stays, together with any documents it holds. Removal happens outside Terraform in two steps: list the stores with `include_archived` to get the ID, and then delete that store through the API.